**Q: For an MCP App resource, the MIME type is just `text/html`, right? And what else goes in each item of `contents`?**

Plain `text/html` is not the right type. A resource for an MCP App (interactive UI that an MCP server renders inside a Claude conversation) must have the type `text/html;profile=mcp-app`. The JavaScript MCP Apps SDK, `@modelcontextprotocol/ext-apps` 1.x, exports that value as `RESOURCE_MIME_TYPE`. In the MCP Apps quickstart, each entry in the `contents` array returned by the `registerAppResource` callback has four fields: `uri` holds the `ui://` URI, `mimeType` holds that constant, `text` holds the HTML string to render, and `_meta` holds UI metadata such as the `csp` settings for the host's sandbox.

```js
contents: [{
  uri: DICE_UI,                 // 'ui://quickstart/dice'
  mimeType: RESOURCE_MIME_TYPE, // text/html;profile=mcp-app
  text: DICE_HTML,              // the HTML string
  _meta: { ui: { csp: { resourceDomains: ['https://unpkg.com'] } } },
}]
```